**Q: I check the `error` field on `NotebookEdit` results to catch failed notebook edits, but it never fires. Why?**

That key is an empty string in the Python Agent SDK, so it can't signal a failure. Check `ToolResultBlock.is_error`, the error flag on the tool's result block, instead.

The rest of the `NotebookEdit` output describes the Jupyter edit. `new_source` is what was written to the cell, and `old_source` is the previous cell source, present for replace and delete. `cell_id` appears when available. You also get `cell_type` (`"code"` or `"markdown"`), `language` for the notebook's programming language, the `edit_mode` that was used, and `notebook_path`. `original_file` and `updated_file` hold the notebook content before and after the edit.